**Pausing a risky command for confirmation**

Because deployment is risky, a sample interactive deployment command for Claude Code stops before acting. It first prints the configuration:

```markdown
Target: $1
Current version: !`cat version.txt`
New version: $2
```

The user then replies "yes" to proceed, "no" to cancel or "edit" to modify the configuration, and the command waits for that input; the steps after confirmation are automated. The comment `<!-- DECISION POINT: User confirms configuration -->` marks the pause, and further comments state why it cannot continue automatically. In the plugin-dev plugin's command-development skill, this pattern is called decision point documentation.